Anthropic's agentic data stack is the company's main way of minimizing errors in self-service analytics, according to its June 3, 2026 article "How Anthropic enables self-service data analytics with Claude". Each layer exists primarily to attack one or more failure modes. Data foundations and sources of truth address entity ambiguity by shrinking the space of plausible entities until a single governed answer remains. Maintenance and validation processes address staleness as the business changes. Skills address retrieval failure by making sure the agent reliably finds and correctly uses that answer.